# Reviewing a helper that defers every tool (Python, Claude API tool search)

A pull request adds this function to prepare the `tools` array for the Anthropic Python SDK. The app uses the tool search tool (Claude 4.5 and later models), through which Claude discovers tools on demand.

```python
def prepare(tools):
    return [{**t, "defer_loading": True} for t in tools]
```

**Comment 1: the search tool gets deferred.** The input list contains the `tool_search_tool_regex_20251119` entry, and `defer_loading: true` must never be set on the tool search tool.

**Comment 2: popular tools now need a search.** With the flag, a tool loads only once Claude discovers it. Without the flag, it is in context from the start. The 3–5 most frequently used tools should go unflagged so that they are callable right away.

**Comment 3: toolsets break.** If the list includes `computer_toolset_20260801` or `browser_toolset_20260801`, this code writes the flag at the entry level, and the API rejects such a request. Those entries take the setting per member tool in their `configs` object. Every enabled member has to resolve to the same value, because a toolset is deferred and expanded whole, and discovering it loads all enabled members at once.

Suggested revision:

```python
LEAVE_ENTRY_ALONE = {
    "tool_search_tool_regex_20251119",
    "tool_search_tool_bm25_20251119",
    "computer_toolset_20260801",
    "browser_toolset_20260801",
}

def prepare(tools, frequent):
    out = []
    for t in tools:
        if t.get("type") in LEAVE_ENTRY_ALONE or t.get("name") in frequent:
            out.append(t)
        else:
            out.append({**t, "defer_loading": True})
    return out
```

For ordinary tools, the flag now lands beside `name`, `description` and `input_schema`. Toolset deferral is left to `configs`.